`ant auth login --profile default` is the fallback command when you have no `ant` profile named `default`; if one exists, `ant profile activate default` is enough. Either way, the aim is to make a workspace login the active profile. At a terminal, the unaliased block of the Anthropic Terraform provider uses the active profile, which matters when it sits next to an aliased admin block for Claude API organization resources.